**Workload Identity User for a Claude Tag service account**

**Workload Identity User** (`roles/iam.workloadIdentityUser`) is the role to grant when Claude Tag acts as a dedicated Google Cloud service account. First enable the IAM Service Account Credentials API in the service account's project. Then grant the role to the same kind of member used when there is no service account: a `principal://` member for one agent (Claude's identity in one Slack channel) or the `principalSet://` member for all of the organization's agents. The grant belongs on the service account's own IAM policy, not on the project.